# HTTP status codes in the Slack × Claude Managed Agents bridge

Several numeric codes appear while setting up and running the `claude-quickstarts` Slack bridge, and each has a specific meaning there.

**2xx (the bridge uses 204).** The handler at `/managed-agents/webhook` returns a 2xx once it has handled the event or chosen to ignore it. Every other response causes a retry. After roughly 20 consecutive Anthropic failures, the endpoint is auto-disabled.

**503.** The bridge sends this deliberately, to a duplicate Anthropic event that arrives while the first attempt is still in progress. Acknowledging it with 204 would record the event as delivered before anyone knows the outcome.

**401.** If the log shows `[agent] kickoff`, no reply appears, and ngrok shows `/managed-agents/webhook` POSTs with 401, then `ANTHROPIC_WEBHOOK_SIGNING_KEY` does not match. No POSTs at all indicates a different problem: an Anthropic workspace mismatch or an unsaved endpoint. Slack's posting errors appear as names after `chat.postMessage failed`: `invalid_auth` for a wrong `SLACK_BOT_TOKEN` (check for `xapp-`), and `missing_scope` when `chat:write` is absent.

**409.** This one comes from `ant apply`, the CLI command that creates the agent and environment. Environment names are unique per workspace, and `quickstart-slack-assistant-env` already exists, usually from the quickstart's old `agents/setup.sh`. The environment is created first, so the agent is missing too. Because `ant apply` cannot adopt an existing resource, there are two ways forward:

```bash
# after changing `name` in environments/slack-assistant.yaml
ant apply agents environments

# or, after deleting that file and setting CLAUDE_ENVIRONMENT_ID in .env
ant apply agents
```

In the second case, `CLAUDE_ENVIRONMENT_ID` holds the ID of the existing environment.